Picture a runbook handed to a new colleague, specific enough that they can carry out the job. That is the standard for writing the instructions inside a Claude Cowork skill, the reusable playbook Claude loads for a matching task. The instructions brief Claude on the skill's purpose, the occasions that call for it, and the way to carry out the work. They live in the file named `SKILL.md`.